An office administrator at a consulting firm answers the same travel-expense questions many times a week. Down the hall, account managers spend their mornings gathering background before client calls. Both wish for a helper that knows the firm's own material.

Base44, an app-building platform powered by Claude and listed in the Claude Marketplace, lets teams build internal AI assistants, meaning AI tools made for a specific team need. The listing gives three examples: a policy Q&A bot, a pre-call briefer and a contract generator. It adds, "Each one works on your own internal data." The administrator's problem matches the policy Q&A bot, and the account managers' problem matches the pre-call briefer. Each team could build its own assistant in Base44, which the listing says requires no developer.